A developer at an electronics retailer has been asked to write down every action that Claude would gain if the company linked its Paytm account. He needs the exact names for the team's internal notes.

Paytm Payment Gateway, the Claude marketplace listing that connects a Paytm merchant account to Claude, provides 12 tools, meaning the named operations made available to Claude. Every name begins with the prefix `fetch_`:

```
fetch_all_orders
fetch_payment_options
fetch_card_bin_details
fetch_order_status
fetch_payment_links
fetch_transactions_by_link_id
fetch_refund_status
fetch_refunds
fetch_subscription_status
fetch_order_by_transaction_id
fetch_settlement_orders
fetch_settlements_by_date
```

He can copy this list as it stands, since these twelve are the tools shown on the listing's page at claude.com/marketplace/plugins/paytm-for-business. The names refer to orders, payment options, card BIN details, payment links, refunds, subscriptions and settlements.